**If the key or bucket control is turned off, can I still see what a region retired?**

Yes, until each entry expires. The Claude API beta object for Google-managed project data controls (Claude on Google Cloud's Agent Platform) includes these lists whether the control is `enabled` or `disabled`. Retired encryption keys appear in `retired_keys` under `cmek`, and retired Cloud Storage buckets appear in `retired_buckets` under `storage`. Both lists put the earliest `expires_at` first.

A retired key entry has `external_key_id` (`ekey_...`), the `region` that retired it, and `expires_at`, the RFC 3339 time when the entry is removed. A retired bucket entry has `bucket_name`, `project_number` (the project holding the bucket, in decimal), `region` and `expires_at`.